Schema validation starts rejecting cost records at a tax-prep chatbot company right after its importer leaves `/v1/organizations/cost_report`, the legacy cost report. The schema allows two tier values, two decimal places and no unknown fields.

All three rules are too tight for `GET /v1/organizations/analytics/cost` in the Usage and Cost Analytics API (beta). `service_tier` now holds the actual tier, where the legacy report gave only `standard` or `batch`. `amount` is a string in cents with six decimal places, so `"123.45"` becomes `"123.450000"`. Two fields are new: `list_amount`, the cost at list prices, and `requests`, the request count, which is `null` when grouping by `cost_type` or `token_type`.

The endpoint also takes more input than its predecessor. It accepts every filter, and it supports `1m` and `1h` time buckets, so the importer can ask for hourly cost for a single API key.